A consultant maintains agent deployments for two clients: a bakery chain on Docker Compose and a freight broker on Kubernetes. Both are going back a version and will upgrade again later, and the consultant doesn't want recent configuration work to vanish.

In self-hosted Claude Managed Agents, repeating an upgrade overwrites the new release's configuration, so copies come first.

On Kubernetes, save the new release's values files. Then put the old server values file and each old sandbox values file in the top directory of the old release's archive.

On Docker Compose, save `.env` and `compose.config.yaml` from the new Compose directory. Besides being overwritten on a repeat upgrade, they might hold the only copy of a secret. Then open the same two files in the old Compose directory, where the stack ran before the upgrade, and make the rollback edits there.